**Byte-stable entries in the Postgres session store?**

*Python Agent SDK, Postgres example adapter. I want entries back exactly as written. How?*

Change the type of the `entry` column. The Claude Agent SDK for Python's reference adapter `PostgresSessionStore` declares it in the `claude_session_store` table like this:

```sql
entry       jsonb  NOT NULL,
```

Because `jsonb` reorders object keys on read-back, it is not byte-stable. Switch the column to `json`, which preserves the text as-is, or to `text`. The SDK itself doesn't need this change: its `SessionStore` contract asks `load()` for deep-equal entries, and it never byte-compares what you stored. Make the switch only when you have your own need for byte-stable storage. The adapter is reference code that you copy into your project, so the change goes in your copy.